**How to Lay Out the Initiation Report's Visuals**

These steps follow the Task 5 (Report Assembly) reference of the initiating-coverage skill, which ships in the equity-research plugin of Anthropic's anthropics/financial-services GitHub repository.

1. **Build Page 1 to the exact institutional format.** It carries an "INITIATING COVERAGE" header, a rating box, analyst info, a chart, bullets and a table. Give each bullet a bold header and specific data, because generic bullets count as a failure.

2. **Include the four mandatory charts.** Revenue by product is drawn as a stacked area chart and revenue by geography as a stacked bar chart. Sensitivity of the DCF (discounted cash flow) valuation appears as a heatmap. The fourth is the valuation football field, a chart that compares valuation ranges.

3. **Embed each chart in the document.** A chart that is only referenced does not count.

4. **Position charts beside their discussion.** Put each one immediately after the paragraph that covers its topic, and never collect them at the end. Insert a chart every 200-300 words.

5. **Add the statistical summary to the comps table.** The comps table lists comparable companies, and its summary must show the maximum, 75th percentile, median, 25th percentile and minimum.

6. **Review density page by page.** Every page needs both text and visuals, with a target of 60-80% page density. A sparse page, or one holding only text, needs to be reworked.